**Binder Gauntlet: backbone generators and sequence design**

Binder Gauntlet, Anthropic's skill for de novo miniprotein binder design, requires at least two backbone generators. The guide's list is RFdiffusion or a successor (RFdiffusion3, RFD4-Proteina), BindCraft, PXDesign, BoltzGen, Proteina-Complexa, and the ESM cookbook's gradient-guided binder design through ESMFold2. Another open de novo binder generator also counts if the user's group trusts it. For sequence design, the guide names ProteinMPNN or SolubleMPNN, from the LigandMPNN code base.